**The Custom label in Claude Code Review's Repositories table**

**Custom** marks a repository whose setting differs from that of its GitHub organization. It appears in the **Repositories** table, under **Organization settings > Claude Ship** on claude.ai, when the organization is covered as a whole by Claude Code Review and an admin later sets that repository differently. Setting **Review runs** on the organization's row again applies the organization's option to such repositories too, apart from those turned off on their own rows.